**Can our learning management system show Claude Academy completions next to our internal courses?**

*We're on Claude Enterprise. I run the LMS, while my director mostly just wants to glance at a report now and then.*

Those are two needs with two tools. For the LMS, use the Admin API's enrollments endpoint, which lists each member's record in each Claude Academy course so that your own systems can consume it. The same endpoint suits matching completed courses with your list of teams or departments, and recognizing members who earn a badge. It requires an Enterprise Admin API key with the `read:academy` scope and isn't available to organizations with HIPAA readiness enabled.

Your director needs no code at all: **Org reports** in Claude Academy shows the organization's report.